The `auth` field with `type: agent_token`, added to an agent's `mcp_servers` entry, makes a self-hosted Claude Managed Agents server send an agent identity token (a short-lived JWT that names the agent) to that MCP server.

```yaml
mcp_servers:
  - type: url
    name: tickets
    url: https://mcp-gateway.example.com/tickets
    auth:
      type: agent_token
      audience: https://mcp-gateway.example.com
```

Every tool listing and every tool call gets a newly signed token. It travels as `Authorization: Bearer <token>`, taking the place of a vault credential.